**Another team at my company apparently has self-hosted Claude Managed Agents already. How do I get in?**

Check whether you belong to the Claude Console organization that has access. If you do, sign in to the Claude Console at https://platform.claude.com and switch to that organization. If you aren't in an organization with access, the request goes to your Anthropic account team.

Self-hosted Claude Managed Agents is the option in which you host both the service and the sandboxes on your own infrastructure. You don't have to use Anthropic's hosted service first, so a team with no Managed Agents history can begin directly with the self-hosted option once access is in place.